On her Windows laptop, Agnieszka copies a folder path from File Explorer, pastes it after `client.py`, and the chat never appears. She cannot tell whether the client or the server is at fault.

With the Python client from the Model Context Protocol (MCP) "Build an MCP client" tutorial (Python MCP SDK 2.4.0 or higher), the first step is to run the server command on its own and check that the server starts. If relative paths aren't working, she should switch to absolute paths. On Windows, a path must use forward slashes or escaped backslashes, so single backslashes need rewriting. Either of these formats works:

```bash
uv run client.py uv --directory C:/projects/weather run weather.py
uv run client.py uv --directory C:\\projects\\weather run weather.py
```

The standalone test is the part after `client.py`: `uv --directory C:/projects/weather run weather.py`.